Prompt caching discounts and the Message Batches API discount can stack on Claude. The Message Batches API processes Messages requests asynchronously and reduces costs by 50 percent, and prompt caching, applied to content marked with `cache_control`, has a pricing discount of its own. Using both can save more than either alone. The extra saving depends on cache hits, which batches provide only on a best-effort basis because their requests are processed asynchronously and concurrently.